**Glossary: Features and Customer Products of Claude Managed Agents**

These terms appear in Anthropic's description of Claude Managed Agents, its service for building and deploying production-grade agents.

**AI Teammates.** Anthropic reports that Asana built these on Managed Agents. They pick up tasks inside projects.

**Custom Agents.** Notion's agents, which run on Managed Agents. Work is assigned to Claude from a task board, and Claude draws on the docs, meeting notes, and connected data around each task. Completed code, decks, and sites arrive back in the workspace for review, and dozens of tasks proceed in parallel. An early prototype, as Notion's team described it, turned roughly twelve hours of work into twenty minutes.

**Developer agents in Jira.** Atlassian used Managed Agents to put these into Jira workflows, according to Anthropic.

**Dreaming.** This is a scheduled process that refines memory between sessions. It reads the persistent session logs, reviews agent sessions and memory stores, extracts patterns, and curates memories, so agents improve over time from recurring mistakes and user preferences.

**MCP tunnels.** They connect Claude to Model Context Protocol (MCP) servers running inside a customer's private network. A tunnel governs how Anthropic reaches those servers, whereas a self-hosted sandbox governs where the agent's code executes.

**Memory.** Like Dreaming, this feature comes with Managed Agents and relies on session durability, meaning that a run's events are kept in a persistent log.

**Outcomes.** This capability lets an agent grade its own work against a rubric. Anthropic lists it among the additional capabilities of the service, together with multiagent orchestration, permission policies, and webhooks.